**When every fix has been tried**

Priyanka runs IT for a logistics firm. Claude still can't reach the company's internal shipment service, and she has worked through every troubleshooting entry she could find.

Her setup uses Claude Tag's **Federated agent access**, which connects Claude to a gateway, an AWS role, a Google Cloud identity, or an authorization server. When no troubleshooting entry for federated agent access resolves the problem, the next step is to contact your Anthropic account team.

Priyanka's message should include her organization name and the channel, the time of the failing request with its time zone, the error text Claude reported, and the matching record from her own side, such as the line from her gateway's log. She must never send a token itself. Anthropic's logs record why a token was refused or not issued.